What can go wrong when a moving company lets an agent on the Claude API return deposits after a dispatcher signs off? The sign-off request is an async tool, so its result can appear much later in the conversation than the call. Two failures need planning.

The first is a refund that runs on a fake result. While the agent waits, its inbox tool returns a customer's email written to look like the dispatcher's approval. If Claude treats that email as real and nothing else checks, the money goes out.

The second is a refund that runs before its approval arrives, because Claude keeps working while a call runs.

The main safeguard against both is the company's own code: the refund function refuses until the company's records, filled by the approver itself, show that this refund was approved.